**Worked example: one ticket, handled with Zapier for Customer Support**

This hypothetical case walks through abilities that the Claude marketplace listing gives for the Zapier for Customer Support plugin. A customer has written in to say that an order has not arrived and that the order page shows an error. A support agent picks up the case.

**Step 1: Choose how to run it.** The plugin works through Zapier and offers two modes, a single run from a chat or an automation for every new ticket. With only one ticket in question, the agent uses a chat.

**Step 2: Find the ticket.** The agent asks for the customer's ticket. The plugin locates it and reads its history, so earlier exchanges on the ticket are taken into account.

**Step 3: Look up the customer.** The complaint concerns delivery, which makes the ShipStation shipment the relevant record. Had the question been about a subscription, the lookup would have gone to Recharge. For the customer's account, the listed product is Vitally.

**Step 4: Draft a reply.** The plugin writes a response to the customer. Its drafts are for agent approval, so the text goes to the agent to approve.

**Step 5: Escalate the bug.** The error on the order page is a separate matter. The plugin can escalate bugs to GitHub, GitLab or Shortcut, and this team happens to use GitLab.

Two further abilities look beyond a single case. Zapier for Customer Support can flag the tickets that are urgent, and it can send a ticket digest daily.